A cache probe is scratch code, but it is not free to run. The probe tests Claude API prompt caching by sending one representative request twice, and both requests are live calls that spend real tokens. A before-and-after comparison around a caching change takes two runs, which makes four requests. Because of that spend, the probe is run only once it has been approved, like other paid model calls in a cost-optimization pass.